`client.beta.sessions.events.list(session_id=session_id)` is the Python SDK call that fills the hole left by a dropped Claude Managed Agents event stream. The SSE (Server-Sent Events) stream has no replay. After an httpx read timeout or a network blip, a fresh connection carries only events emitted once it is open, and whatever happened during the outage never appears on it. The list call returns the session's event history, which is where those missed events can be read.

```python
history = client.beta.sessions.events.list(
    session_id=session_id,
)
```